**`client.files` or `client.beta.files`? I keep mixing them up when fetching results from a Claude Managed Agents session in Python.**

Both get used, for different jobs. Listing a session's files goes through `client.beta.files.list()`, because filtering by `scope_id` (the session ID) needs the `managed-agents-2026-04-01` beta header, which you pass in `betas`. Uploading and downloading use plain `client.files`. Here is the full retrieval pattern for Claude Managed Agents, which is in beta:

```python
files = client.beta.files.list(
    scope_id="sesn_abc123",
    betas=["managed-agents-2026-04-01"],
)

content = client.files.download(files.data[0].id)
content.write_to_file("output.txt")
```

The example takes the first entry in `files.data`, downloads it by its `id`, and saves it locally as `output.txt`. The matching upload call, used before mounting a file in a session, is `client.files.upload()`.